When deciding where subtitles fit in a QuickDesign pipeline that ends at a higher resolution, there is no required sequence relative to the upscale. Subtitle post-processing, covered in the reference file `../references/auto-subtitle.md`, works whether it comes first or second. That guidance is from the QuickDesign skill in the claude-plugins-community repository and concerns the Topaz upscaling model `topaz-video-upscale`.